Tasks in enterprise apps can be handled by Glean skills, which first have to be discovered and then run. The Glean plugin for Claude, which runs on the user's computer, includes a skill that covers both steps for enterprise app tasks. It appears in the plugin's list of contents as glean_run.